Priya builds software for a catering company. It sends Claude separate, simultaneous requests that each assess one menu concept for a wedding, then makes a closing request to pick the winner. She is about to rewrite that closing prompt so that Claude works through every menu's merits again from the beginning.

That rework is unnecessary. Her design is a parallelization workflow, and the closing request is its aggregator step. In the aggregator, Claude does not need to compare the options from scratch, because the detailed evaluations have already been gathered. Priya passes in the menu analyses and asks Claude to compare them and recommend one. Claude can then focus on evaluating those results and identifying the most promising menu.